**Questions Claude can answer before an investment memo is written**

Is Microsoft's cloud segment becoming a larger portion of the business? How efficiently does the company convert earnings to cash, and is profitability improving or declining? Claude can address these once the fundamentals and competitor data have been retrieved. The user requests segment growth versus company growth, the free cash flow conversion rate, margins against last year and against peers, shifts in segment mix, and any customer concentration risks visible in the business relationships data. These requests make up the Analyze phase of the investment memo workflow.